**Q: I always figured any bad ID in a URL path means 404. So why is the remote transcript call handing me 400s?**

The Claude Compliance API separates malformed IDs from unmatched ones. Remote sessions run in the cloud and carry IDs of the form `cse_...`. If the value you put into `GET /v1/compliance/apps/sessions/remote/{session_id}/messages` is not a well-formed `cse_` identifier, the endpoint responds with 400 Bad Request.

The 404 `Remote session not found.` is for the other cases: the session doesn't exist, was deleted, belongs to an organization your key cannot read, or is still `pending`.

Resending a 400 unchanged won't help. Inspect the value your code inserts into the path and compare it with the IDs from `GET /v1/compliance/apps/sessions/remote`.